**My script runs Claude Code non-interactively and stderr has a wildcard warning that cites `claude-settings-<hash>.json`. No such file exists. What do I edit?**

Edit the JSON that you pass to `--settings`. A `claude-settings-<hash>.json` path that isn't on disk is how Claude Code labels an inline `--settings` value.

In non-interactive mode with text output, the full warning about a `Bash` allow rule with a wildcard before the rest of the command goes to stderr. It names the rule and puts the rule's origin in parentheses, beginning like this:

```text
Permission allow rule (.claude/settings.json): Bash(git -C * status *) has a wildcard before the rest of the command
```

The parentheses can hold a settings file path, as shown, or the `--allowed-tools` flag itself. Fix the rule at the place named.